After describing an accessibility overhaul for his school district's website, Kwame sees Claude reply with a list of four possible pieces of work, but none of them is running. He isn't sure whether he must retype the ones he wants.

No retyping is needed. In Claude Code's Projects, available in public beta on Pro, Max, Ultra, Team, and Enterprise plans, Claude normally starts a thread, a parallel session, for each task. Sometimes it proposes threads instead of starting them, and shows them in a **Suggested threads** list. To start one, Kwame clicks the arrow on that suggestion. When several are listed, as here, a button under the list starts all of them. He can begin with just the navigation suggestion through its arrow, or use the button to launch all four.